**When paid overflow starts and when it stops**

Before a week of grant deadlines, Helen, a nonprofit director on Claude Max, wants to know exactly when she would begin paying extra and what would eventually halt her work.

With usage credits enabled on a paid Claude plan (Pro, Max, or Ultra), the switch happens when she fully uses one of her included limits: any five-hour session limit, the weekly limit, or the Fable weekly limit on Max and Ultra plans. Her requests then keep working on pay-as-you-go billing at standard API rates.

Usage continues until one of two things happens. Either she reaches her monthly spend limit, or her credit balance runs out while auto-reload (the automatic top-up purchase, available only on the web) is off. Helen can review both her spend limit and her credit settings in **Settings > Usage** before the busy week.